**Code review: `injection_location` payloads for create and update**

A pull request manages `environment_variable` credentials in Claude Managed Agents vaults (beta). With this credential type, the sandbox holds a placeholder that is replaced by the real secret at egress. The `injection_location` object is optional, lives in `auth` next to `networking`, and has the booleans `header` and `body`, which enable substitution in those request parts. The comments below cover four JSON payloads.

**Payload A, sent on create to turn off body substitution:**

```json
{"injection_location": {"body": false}}
```

This fails with a 400. On create, the omitted `header` defaults to `false`, so both locations end up disabled, and every credential needs at least one enabled. Send `{"header": true}` to get a header-only credential.

**Payload B, the same JSON sent on update:**

```json
{"injection_location": {"body": false}}
```

This behaves as intended when `header` is currently enabled. Updates merge one field at a time, so `body` turns off and `header` keeps its value. On a credential where only `body` is enabled, the update would disable both and return a 400.

**Payload C, meant as "use the default":**

```json
{"injection_location": null}
```

An explicit `null` is rejected with a 400 that says "omit the field instead". Leave the object out, and note that doing so on create enables both header and body.

**Payload D, meant as "leave `header` alone" on update:**

```json
{"injection_location": {"header": null, "body": true}}
```

A `null` in either field draws the same 400. Remove `header`, and the merge preserves it.